A response from Claude Sonnet 5.6 can end because the context window has no room left. Applications written for Claude Sonnet 4 need a new case for this in their stop reason handling when they move to the newer model. The value to match, reported as the stop reason of the Messages API response, is `model_context_window_exceeded`.